**Request access** is the option for someone who opens the link to a Claude Tag artifact, a web page published from a Slack session, without channel access or a share. That person can't see the page. If they're signed in to your organization, they can select **Request access**. A member of the source channel who has a Claude account in your organization can then approve or decline the request under the page's **Share** button.